`onCreateBOResponse` is the callback that the Zoom plugin's breakout room workflow for the Zoom Windows Meeting SDK waits for after calling `IBOCreator::CreateBO`, the Creator role's method for creating a breakout room. The handler that creates the rooms ends at that wait:

```cpp
creator->CreateBO(L"Team Alpha");
creator->CreateBO(L"Team Beta");

// Step 3: Wait for onCreateBOResponse callback...
```

Assigning users and starting the rooms come only afterwards, in a separate handler named `OnRoomsCreated`.